**Q: I'm new to this. If I make a picture with the Passport & ID Photo plugin, can I also get something laid out for printing on paper?**

You can. Along with the passport or ID photo itself, the Passport & ID Photo plugin in the Claude marketplace can produce a print sheet. Its listing gives two sizes for that sheet: 4x6 in (inches) or 10x15 cm (centimetres). The print sheet is optional, so you can take the passport or ID photo without it. The plugin makes that photo from a picture in your MegaScenes library, cropped and sized at 300 dpi, and the 4x6 in or 10x15 cm sheet is an addition to it.